**When a half-written answer isn't worth keeping**

A résumé builder on claude-sonnet-5-5 sometimes gets a refusal after two sentences of a cover letter. The developer prefers a fresh letter from a second model but fears that starting over forfeits the credit from the first attempt.

Fallback credit on Claude Platform (beta, header `fallback-credit-2026-07-01`) usually allows the fresh start. A refusal can return a token, `stop_details.fallback_credit_token`, alongside the flag `stop_details.fallback_has_prefill_claim`. When the flag is `true`, continuing the response isn't the only option: the unchanged request also redeems the token. The exception is a request in which server or MCP tools ran before the refusal. There the unchanged request doesn't redeem.

On some cloud platforms, `fallback_has_prefill_claim` can be missing while the token has a value. Code that runs across platforms should therefore test the token itself, since a missing flag doesn't mean a missing token.